`provides.modules`, part of the `e.provides` field on Claude Code's `plugin.register` event, can be emptied to load a plugin without its hooks module. `e.provides` lists the plugin's parts by kind and requires Claude Code v2.1.326 or later. A policy mod's fail-closed `.catch` handler, which runs when the load check throws, uses it this way for user mods:

```javascript
if (e.provides && !next.called) return next({ ...e, provides: { ...e.provides, modules: [] } })
```

When `e.provides` is present and `next.called` is false, this stops the unchecked mod rather than its whole plugin.